**Code review: a Python module that pins Claude Haiku 4.5 on Google's offering**

A pull request adds this module for a document summarizer that calls Claude Models on Google Cloud (Google managed), the offering that Google operates as part of Google Cloud's Agent Platform:

```python
from anthropic import AnthropicVertex

project_id = "MY_PROJECT_ID"
region = "global"
MODEL = "claude-haiku-4-5-20251001"

client = AnthropicVertex(project_id=project_id, region=region)
```

**Comment 1: the client is correct.** `AnthropicVertex` is the Python SDK client for this offering, and `pip install -U "anthropic[vertex]"` installs it. Replace `MY_PROJECT_ID` with the real project ID.

**Comment 2: the model ID needs a fix.** For models earlier than Claude 4.6, this offering puts `@` before the snapshot date instead of a hyphen:

```python
MODEL = "claude-haiku-4-5@20251001"
```

**Comment 3: record where availability and retirement are tracked.** The module pins both a model and a region. Google Cloud's "Anthropic Claude models on Agent Platform" page lists which Claude models each region offers, along with their retirement dates: https://docs.cloud.google.com/gemini-enterprise-agent-platform/models/partner-models/claude. Put that link in a comment beside `MODEL`, so that anyone who edits `MODEL` or `region` checks the pairing and the retirement date first.

**Comment 4: check input sizes.** On this offering, Claude 4.6 and later models and Claude Mythos Preview have a 1M-token context window, and other Claude models have 200k tokens. Claude Haiku 4.5 falls in the 200k group. Agent Platform also caps request payloads at 30 MB, and large documents or many images might hit that cap before the token limit.

**Comment 5: plan how documents arrive.** The Files API and URL sources for images and documents aren't supported on this offering, so the summarizer can't depend on either.